**Is there a ready-made worker in the Anthropic Go SDK for self-hosting managed-agents sessions, or do I write the polling loop myself?**

There is a complete one. The package `github.com/anthropics/anthropic-sdk-go/v2/lib/environments` provides it:

```go
environments.NewEnvironmentWorker(client, environments.EnvironmentWorkerOptions{...})
```

Calling `worker.Run(ctx)` polls the environment for work. For each session, the worker sets up the workdir and skills, runs your tools, and keeps the work item alive until the session is done.

When you have already claimed an item, call `worker.HandleItem(ctx, environments.HandleItemOptions{...})`, which does the same work for that one item. Your tools use the `anthropic.BetaTool` shape, the same one that the SDK's Messages tool runner takes.